The HealthEx integration, which brings personal health records into Claude for Pro, Max, and Ultra users in the United States, is connected only when the user explicitly chooses to enable it. In conversations where HealthEx data is being discussed, the user must consent to each integration, a safeguard against sensitive health data being shared inadvertently with other connectors. Anthropic's Consumer Health Data Privacy Policy describes how the information is collected, used, and protected.